**A long debugging dialogue with Claude without reprocessing the backlog**

A developer and Claude have traded twenty messages about a failing build, and every new reply depends on what came before. The full context has to stay available, but running the same backlog through processing each time is wasteful. In a working setup, the latest assistant and user turns are the only content written to the cache, and everything through the previous turn is read from it. The Messages API provides this through incremental prompt caching, using a `cache_control` marker on the last block of the newest message.